Suppose a Claude Managed Agents agent has started a tool call that has not finished, and you send it a message in the meantime. You want an answer, and you want the agent to make progress instead of waiting for the call to return. The Managed Agents feature that allows both while tool calls run is called async tools.